An impatient food truck owner hands over his approved brief and says to skip the schedule review and start making graphics, including one for his newsletter.

The approval gates of the canva-creator skill in Anthropic's small-business plugin stand in the way of both shortcuts. At pre-flight, before Stage 1 begins, Claude shows him the generation budget, meaning the total design count, and waits for his approval. Checkpoint 1, where he approves the posting calendar, is never skipped, because generating before the calendar is approved is the largest source of wasted work in this skill. The newsletter gets no graphic: email rows receive no Canva calls, and Claude re-checks the calendar's `Path` column before every API call. His email is drafted as plain text instead.